Priyanka writes backend services for a logistics company, and much of her week goes to code that publishes and reads event streams and keeps message formats consistent between teams. She uses Claude and wonders whether anyone has packaged skills for this kind of work.

The Claude plugin marketplace on claude.com lists one: the Streaming Skills Plugin. Its description reads, "Skills for streaming application developers, covering Kafka and Flink client libraries and Schema Registry." The stated audience is streaming application developers, which describes Priyanka, and the three named areas are Kafka client libraries, Flink client libraries and Schema Registry.

She can find the listing at https://claude.com/marketplace/plugins/streaming-skills-plugin. The page has an "Add to Claude" link, which opens in a new tab, and a "What's included" list that describes the individual skills.